**Stubs in Claude Code mod tests**

A stub is a hook that answers in Claude Code's place during a mod test run by `claude plugin test`. Stubs are needed because a test runs no model, no store, and no tool, so any answer the mod expects from Claude Code must come from the test. Every test function gets two arguments to support this. `$` fires events through the mod's hooks, and `on` registers the stubs.

```typescript
test('a passing grade is reported', async ($, on) => {
  // on(...) registers stubs; $ fires events
})
```